**Q: Is there a cheat sheet for the MCP converter functions in Anthropic's Python SDK? I can't remember the import or which call each output feeds.**

All four client-side Model Context Protocol (MCP) helpers share one module, available with `pip install "anthropic[mcp]"` on Python 3.10 or later:

```python
from anthropic.lib.tools.mcp import (
    async_mcp_tool,
    mcp_message,
    mcp_resource_to_content,
    mcp_resource_to_file,
)
```

Each one has its own destination:

- `async_mcp_tool(tool, mcp_client)` produces tools for `client.beta.messages.tool_runner()`.
- `mcp_message(message)` produces messages for `client.beta.messages.create()`.
- `mcp_resource_to_content(resource)` produces a content block that also goes to `client.beta.messages.create()`, inside a message.
- `mcp_resource_to_file(resource)` produces a file object for `client.files.upload()`.

These helpers are for cases where you manage the MCP client connection yourself, such as local servers, prompts or resources.